A fraud investigator gets one fake site taken down, only to suspect that the same person runs others. He wants each case to make the next one shorter. Doppel's investigation agent, described in Anthropic's case study on Doppel, works that way. It goes deeper than a standard scan to see what a suspicious site is really doing. It then pivots, meaning it follows anything unique to the threat actor, such as a phone number, a phishing kit or a dedicated server, to find related sites and infrastructure. Whatever the agent confirms goes back to the Doppel Threat Graph, where Doppel maps attacker infrastructure. The next investigation therefore starts with more of that actor's infrastructure already mapped.